A company that takes part in the Model Context Protocol project can keep building, selling and using whatever products it chooses. If it has a specific antitrust question, its own lawyers are the people to ask. Both points are stated in the MCP Antitrust Policy, which offers general compliance guidance and places no limit on participants competing in the marketplace.